**Zero entries, then one**

Two replays of the same `thinking` block should give contrasting results when the Claude API's preserved-thinking check works, for instance on Claude Fable 5.2. Sending the history back untouched yields an empty list of transformations. Changing the first user message yields exactly one, recording that the block was dropped because the preceding conversation no longer matches. In field terms, that is `input_transformations: []` followed by one `{"type": "thinking_dropped", ...}` entry with `reason: "prefix_binding_mismatch"`, the result that marks a passing `drop_block_probe.py` (Python) self-test.